The developer of a chemistry lab assistant is building a debug panel. When one Claude model declines and another picks up the request, she wants a line showing who handed off to whom. Her requests use the Claude API's beta `fallbacks` parameter, which re-runs a refused request on another model inside the same call, with `claude-fable-5-2` first and `claude-opus-4-8` behind it.

The handoffs are recorded in `response.content`. Blocks of `type: "fallback"` mark the switch points, one block for each model that ran and declined in that turn. `block.from.model` names the model that declined, and `block.to.model` names the one that continued. In the TypeScript SDK:

```typescript
for (const block of response.content) {
  if (block.type === "fallback") {
    console.log(`${block.from.model} declined; ${block.to.model} continued`);
  }
}
```

These blocks show switches only; sticky turns carry no fallback block.